A developer adding up token usage for a tool-calling request with thinking enabled must count the thinking block, the text response and the tool use request as billed output tokens. Those three items occupy space in Claude's context window, and so do the tool definitions and the user message that were sent as input. This breakdown describes the opening turn of thinking with tool use on the Claude API, before any tool result has been returned.